Which Claude models are supported, and how does a customer enroll? For Enterprise Frontier Safeguards (EFS) on Google Cloud's Agent Platform, a beta feature that keeps encrypted copies of covered prompts and responses in the project's Cloud Storage buckets, both answers are published by Google. A team planning its enrollment should therefore read Google's EFS documentation for the model list and the enrollment steps.